Some models on the Claude API offer just one kind of thinking: extended thinking, now deprecated. An application on such a model can keep using extended thinking for the time being, then switch to a model that has adaptive thinking. If it asks the extended-only model for adaptive thinking, the request fails with status 400 and this message:

```text
adaptive thinking is not supported on this model
```